The Calendly listing in the Claude marketplace includes four tools named for working with Event Types themselves:

```
event_types-create_event_type
event_types-update_event_type
event_types-list_event_types
event_types-get_event_type
```

Each name begins with the `event_types-` prefix, followed by an action: create, update, list or get. The listing's description says that Calendly in Claude lets users "Create and update Event Types" through simple conversations, and the first two tool names match those two actions.